Customers of a financial institution should be able to tell whether they are dealing with an AI agent or a person. They should also be told what the agent can and cannot do, and have a straightforward route to a human specialist when one is needed. Anthropic recommends these practices in its October 30, 2025 article "Building AI agents for financial services," which says this clarity builds confidence and encourages broader adoption of AI-assisted services.